When choosing a Claude 5.x model to convert invoice text into fields defined by a JSON schema, a developer can pick from Haiku, Sonnet or Opus. The Haiku option is `claude-haiku-5-5`. Sonnet offers `claude-sonnet-5-6`, `claude-sonnet-5-5` and `claude-sonnet-5`, and Opus offers `claude-opus-5-6`, `claude-opus-5-5` and `claude-opus-5`. Each of these seven returns a response that follows the schema sent with the request, through Claude Platform's stable structured outputs feature.